The Code Modernization plugin for Claude Code, part of Anthropic's `claude-plugins-official` marketplace, is licensed under Apache 2.0, with the terms in its `LICENSE` file. Its commands, agents and workflows are written in markdown and JavaScript. Users can fork them to change the prompts or the steps to suit their own stack.